Searching for a resource type that matches his company's non-GitHub Git server, a developer of dental imaging software finds only one with GitHub in its name and assumes that he must mirror the code elsewhere.

No mirror is needed. In self-hosted Claude Managed Agents, `github_repository` is the resource type for any Git host, provided that the host is allowed in the server's settings file. He adds the resource when creating the session and gives it two things: the repository's HTTPS URL and an access token. The requests described under "Accessing GitHub" in the Claude Managed Agents documentation, token rotation among them, work against his self-hosted server.

One check comes first. Whoever can commit to the repository can instruct the agent through the skills in its `.claude/skills` directory, so he reviews who has commit access before attaching it.